**I mostly run the Claude Code CLI in VS Code's integrated terminal rather than using the chat panel. I assume the extension's attach settings don't touch the CLI?**

They do apply there. Both `claudeCode.attachSelection`, which governs automatic sending of selected text and requires Claude Code v2.1.300 or later, and `claudeCode.attachOpenFile`, which governs the open file's path, also take effect when the Claude Code CLI runs in VS Code's integrated terminal. The two surfaces differ in one respect you should know about. Only the chat panel withholds text you select in some excluded or ignored files. The CLI in the integrated terminal doesn't do that withholding, so don't rely on it when you work there.